A ceiling on how often web search runs during a single Claude Messages API request is set in the tool's own definition inside `tools`. The ceiling counts uses of the tool in that API request, and it can go as low as one use but no lower. On the `web_search_20250305` tool, the optional field that holds this number is `max_uses`.

```json
"tools": [
  {"type": "web_search_20250305", "name": "web_search", "max_uses": 1}
]
```